When a request to change an organization's API key through the beta Claude API endpoint Update API Key (`POST /v1/organizations/api_keys/{api_key_id}`) ends in HTTP status 403, the body may name a specific code in `error.details.error_code`. This endpoint lists two codes for status 403, namely `api_key_requester_unconfirmed` and `sandbox_egress_restricted`. Apart from them, the general HTTP errors of the Claude API can also occur.